**New to this API. When an employee asks for more Claude usage, what data do I get about the request?**

The Claude Enterprise Admin API (public beta, Enterprise plans with usage credits enabled) represents it as a SpendLimitIncreaseRequest object with these fields:

- `type`: always `"spend_limit_increase_request"`
- `id`: prefixed `slir_`
- `created_at`: when the member submitted it
- `status`: `pending`, `approved` or `denied`
- `resolved_at` and `resolved_by`: both `null` while pending
- `actor`: the `user_actor` who submitted the request
- `spend_summary`: the requester's live effective limit and period-to-date spend

Handle a missing `spend_summary`. It's normally present while the request is pending, but it may be `null` if it couldn't be computed, and it's always `null` once the request is resolved.